Bucket first, workspace second: in this order, the bucket is added and passes **Test setup**, and a new workspace is then created with the **Enterprise Frontier Safeguards** card selected and the bucket chosen under both storage settings. An optional key of your own is registered and attached afterward on that workspace's Data retention page. This path to the beta feature on Claude Platform on AWS is for organizations with Legacy Zero Data Retention (ZDR), whose existing **Legacy ZDR** workspaces can't select the card.